Conflation is the central failure mode in harness design for an eval of a Claude-powered application. The harness is the code around the model call. Conflation happens whenever something that the model did not cause, such as an infrastructure error, a truncated response, a broken tool or a retry delay, is recorded in the same column as a genuine model result. The eval then attributes to the model something that belongs to the plumbing.